**I'm setting up our agency's Claude for Government tenant by myself. Is it fine to stay the only tenant admin?**

Add at least one more tenant administrator when you first set up the tenant, so that you are not the only person with tenant-level access. You do this on the **Admins** page of the tenant admin portal. It matters because only tenant administrators can open that portal, and new people get tenant-level access by being added by an existing tenant administrator. Organization owners don't fill the gap, since the tenant administrator list is separate from any role a person holds inside an organization.